**Stopping an MCP Inspector load test early**

Pressing Ctrl+C during a load test in the MCP Inspector CLI does not discard the measurements gathered so far. The CLI prints the latency and error-rate summary for whatever completed before it stops, and a SIGTERM signal is handled the same way. A script can recognize such an interrupted `--load` run by exit code `130`, or by the value `interrupted` in the `code` field of the JSON envelope on stderr.